A technology lead reviewing how an assistant pulls investment data asks what happens if the first answer is about the right family but the second drifts to a different one. For reads of CAIS, Anthropic's Claude for Financial Advisors plugin covers this in `providers/cais/ask-caisey.md`, its rules for questioning CAISey, CAIS's assistant, through the `ask_caisey` tool.

A later answer in a thread keeps the thread's household. If that answer names a household, it must be the same one. If it names another, Claude is told to return `IDENTITY MISMATCH` and ask nothing more. Suppose a thread opened on the Vasquez Household and the follow-up answer names a different household: the read ends there with that status. Follow-ups prompt this naming, since each one ends with the sentence "Please name the household you are answering about."